**Four mistaken beliefs about moving from Claude Haiku 4.5 to Claude Haiku 5.5**

*"Only Claude Haiku 5.5 inflates token counts."* A tokenizer converts text into tokens, the units in which prompts are counted. Claude Haiku 5.5 did not get a tokenizer of its own. It adopted the newer one found in Claude 4.7 and later models, and every model on that tokenizer turns a given text into roughly 30 percent more tokens than Claude Haiku 4.5 does, with the precise rise set by the content.

*"Multiplying old counts by 1.3 gives the new counts."* That multiplication gives a rough guess. A product catalog, a block of source code and a chat message need not grow by the same amount, because the increase follows what the text contains. A number that a system relies on should come from counting the prompt again on Claude Haiku 5.5.

*"A new tokenizer means rewriting the request builder and response parser."* The shape of Claude API requests and responses is independent of the tokenizer, so this change alters no field or structure. Other Claude Haiku 5.5 changes do touch parsing: adaptive thinking is on by default, so a response can open with `thinking` blocks, and code should pick content blocks by `type`. That behavior has nothing to do with tokenization.

*"Every application has to handle the account restriction on thinking blocks."* Thinking blocks, the content blocks of type `thinking` in a response, work on Claude Haiku 5.5 only in the account that produced them or in an account linked to it. The rule matters only to systems that store conversations and replay them through a different account. A chatbot that begins and continues each conversation through one account has nothing to change for it.